While reviewing a draft, a biostatistician asks where the line falls between a participant who took enough of the treatment and one who missed too much. The clinical-trial-protocol skill in Anthropic's anthropics/healthcare repository answers under Acceptable Compliance Threshold, part of protocol Section 6.5. It states that at least 80% compliance with the study intervention is typically expected.

That same figure defines an analysis group. The skill describes the per-protocol population as participants with ≥80% compliance, where compliance is actual doses taken divided by expected doses, times 100%. A participant at exactly 80% qualifies, and one at 78% does not. The word "typically" matters: 80% is the skill's usual expectation for the protocols it drafts. The skill's own disclaimer says that generated protocols are preliminary and do not substitute for professional biostatistician review, so the threshold remains hers to check.